**Claude Code channel reply tool: which handlers, which arguments?**

Two handlers, on the channel's MCP `Server` instance (`mcp`). The list handler advertises `reply` with two required strings, `chat_id` and `text`. The call handler sends the message, returns `sent`, and throws for any other tool name. In TypeScript:

```ts
mcp.setRequestHandler(ListToolsRequestSchema, async () => ({
  tools: [{
    name: 'reply',
    description: 'Send a message back over this channel',
    inputSchema: {
      type: 'object',
      properties: {
        chat_id: { type: 'string', description: 'The conversation to reply in' },
        text: { type: 'string', description: 'The message to send' },
      },
      required: ['chat_id', 'text'],
    },
  }],
}))

mcp.setRequestHandler(CallToolRequestSchema, async req => {
  if (req.params.name === 'reply') {
    const { chat_id, text } = req.params.arguments as { chat_id: string; text: string }
    send(`Reply to ${chat_id}: ${text}`)
    return { content: [{ type: 'text', text: 'sent' }] }
  }
  throw new Error(`unknown tool: ${req.params.name}`)
})
```

`send()` is your own outbound function. Channels, the MCP servers that push events into Claude Code sessions, are in research preview; Team and Enterprise organizations must enable them explicitly.